`caching` on the advisor tool definition (Claude Messages API, beta) defaults to `null`, which leaves prompt caching of the advisor model's own transcript off. An object with `type` `"ephemeral"` and a `ttl` of `"5m"` or `"1h"` enables it across the executor model's advisor calls within a conversation. The object is an on/off switch, not a breakpoint marker like `cache_control` on content blocks, and the server determines the cache boundaries.

```json
{
  "type": "advisor_20260301",
  "name": "advisor",
  "model": "claude-opus-5-6",
  "caching": {"type": "ephemeral", "ttl": "1h"}
}
```